The `enforcement_actions` list on a Claude Platform user profile isn't a history. It shows the restrictions and bans that Anthropic has open on the profile, and an action drops off as soon as it ends. A restriction you read in one response can therefore be absent from a later one. If you need a record of past actions, store each action when you read it.